**Someone mentioned "trusted devices" on claude.ai projects. What is that, and can I list the affected projects before running my tagging job?**

It is a protection available for projects in the new projects experience. People can use a protected project only on a device that they registered as trusted.

You can't build the list programmatically, because no API shows which projects are protected. What your job will see is a `404` when it requests such a project's tags, identical to the error for a deleted project, since an Admin API key isn't tied to a device. The protection doesn't strip anything: the project keeps its tags. Project tags are a beta feature, with the header `ce-project-tags-2026-10-09`.